Three strengths, three areas for improvement, a pass or fail score on the team's criteria, and one highest-leverage item to practice next are included in the feedback an Anthropic business development rep receives for a discovery call. Claude produces the per-call scorecard by comparing the Gong transcript with the team's discovery call playbook. John Albert's article of August 7, 2026 names this workflow the call coach skill.